At a manufacturing company, a build engineer uses Claude Code through Amazon Bedrock on a network that restricts outbound traffic, with an `awsCredentialExport` helper for credentials. Claude Code hangs for several minutes every time it starts.

Updating to Claude Code 2.1.206 or later resolves this. That release fixed a multi-minute Bedrock startup hang that occurred when an `awsCredentialExport` helper was used on networks with restricted egress.

Version 2.1.206 brought other changes she may use day to day. The `/cd` command gained directory path suggestions, matching how `/add-dir` behaves. For gateway users, `/login` began supporting Anthropic-operated public gateway endpoints. And the release improved the quality of `/code-review` findings on `claude-opus-4-8` across all effort levels, which matters if she reviews pull requests with that model.